**FAQ: where did my Claude Agent SDK options go in Claude Managed Agents?**

Claude Managed Agents (in beta, beta header `managed-agents-2026-04-01`) runs the agent loop in Anthropic's infrastructure, while the Claude Agent SDK runs it in a process that you operate. These answers cover the SDK features that don't move to the server.

*Which features do I have to rebuild?*
There are four groups: plan mode, output styles and slash commands, the `PreToolUse` / `PostToolUse` hooks, and `max_turns` (`maxTurns` in TypeScript). The SDK handled these automatically. Your client owns them after the migration, which is the tradeoff for Anthropic running the loop.

*My users type slash commands. Who handles them now?*
Your client does. Slash commands and output styles are applied in your own code, either before you send the `user.message` event or after you receive the `agent.message` event.

*How do I cap the number of turns?*
Keep a counter in your client. Client-side counting is the replacement for `max_turns`.

*Where does hook logic go for a tool that I wrote?*
A custom tool is declared on the agent as `{"type": "custom", ...}`, and your client runs it. Each call arrives as an `agent.custom_tool_use` event before you respond with `user.custom_tool_result`, so the hook logic belongs in that event handler.

*What about built-in tools?*
They run automatically inside the session sandbox. To review every call, use `permission_policy: always_ask`, and send `user.tool_confirmation` events for calls that pause for your approval.

*Is `auto` an equivalent choice?*
Not if you need to review everything. With `auto`, the server evaluates each call, and any call that it evaluates as safe runs without reaching your client.

On Amazon Bedrock, parts of this guidance don't apply as written, so read Claude Managed Agents for Amazon Bedrock first.